An events manager is planning an online product launch. She wants speakers to appear inside a 3D venue in the company's colors, and she wants her hosts to run the sessions from within that venue. The Unreal Meeting SDK skill in the partner-built Zoom plugin for Claude (in Anthropic's knowledge-work-plugins repository) describes this as its virtual event experience scenario.

That scenario has three parts. The Unreal scene renders the branded environment, which gives her the venue. The Zoom Meeting SDK feeds participant media into scene surfaces, so the people in the meeting show up on surfaces within the scene. Hosts control sessions from an Unreal UI panel. When she briefs her developers, she can ask for each part: a branded scene, media routed onto its surfaces, and a host control panel in Unreal.